A developer building a release assistant for a crossword-puzzle app wants it to call GitHub's own tools, such as the one that opens pull requests. The draft agent definition names the server but nothing else, and the developer is hunting for a place to put a password.

Claude Managed Agents needs two declarations in `client.beta.agents.create`. `mcp_servers` declares the GitHub MCP server, and an `mcp_toolset` entry in `tools` refers to it by name. In the TypeScript SDK:

```ts
const agent = await client.beta.agents.create({
  name: 'GitHub Agent',
  model: 'claude-opus-5-6',
  mcp_servers: [
    { type: 'url', name: 'github', url: 'https://api.githubcopilot.com/mcp/' },
  ],
  tools: [
    { type: 'mcp_toolset', mcp_server_name: 'github' },
  ],
});
```

`mcp_server_name` matches the server's `name`. No auth goes in the agent definition. The GitHub MCP OAuth credential is kept in a vault and reaches the agent through the session's `vault_ids`.